A support-desk developer notices that his homemade Python chatbot forgets the previous question the moment a user asks a follow-up. The `MCPClient` class in the Python Model Context Protocol (MCP) client tutorial (docs version 2026-07-28) keeps a `messages` list that holds the conversation, so Claude can answer follow-up questions. It also stores the server connection, an `AsyncExitStack`, and the tools:

```python
class MCPClient:
    def __init__(self):
        self.client: Client | None = None
        self.exit_stack = AsyncExitStack()
        self._anthropic: Anthropic | None = None
        self.tools: list[dict] = []
        self.messages: list[dict] = []

    @property
    def anthropic(self) -> Anthropic:
        if self._anthropic is None:
            self._anthropic = Anthropic(api_key=os.getenv("ANTHROPIC_API_KEY"))
        return self._anthropic
```

The Anthropic client is created lazily. The `anthropic` property builds it from the `ANTHROPIC_API_KEY` environment variable the first time it is needed and returns the same instance afterward.